Sofia administers Claude Code for several hundred developers. After pushing a new central configuration, she messages people one by one to ask what their machine picked up. She would like to see the answer in the telemetry she already collects.

`OTEL_LOG_MANAGED_SETTINGS` provides that. Setting it to `1` adds two things to `managed_settings_resolved` OpenTelemetry log events: the redacted managed settings, and a SHA-256 digest of the settings before redaction. It is disabled by default and requires Claude Code v2.1.274 or later.

The variable goes under the `env` key of a settings file:

```json
{
  "env": {
    "OTEL_LOG_MANAGED_SETTINGS": "1"
  }
}
```

Placement matters. The variable works from the shell, user settings, or managed settings, while a value in project or local settings doesn't turn it on. OpenTelemetry monitoring keeps its startup values until `claude` is relaunched.